Three wishes might prompt a Bedrock customer to look at the other AWS route to Claude: trying new models and features on release day, getting help straight from Anthropic, and seeing quotas and usage analytics in the Claude Console. All three are offered there, with the caveat that same-day access is typical rather than guaranteed and feature limitations exist. That route is Claude Platform on AWS.